# Decision guide: getting content out of a PDF with the research-agent `pdf` skill

The `pdf` skill's SKILL.md, in the research-agent demo of anthropics/claude-agent-sdk-demos, covers essential PDF operations with the Python libraries pypdf, pdfplumber and reportlab and with command-line tools such as pdftotext and qpdf. Three of these extract text, and the examples suggest which fits which need.

**You want a page count and one string of text in Python.** Use the pypdf quick start, which concatenates the text of every page.

```python
from pypdf import PdfReader, PdfWriter

reader = PdfReader("document.pdf")
print(f"Pages: {len(reader.pages)}")
text = ""
for page in reader.pages:
    text += page.extract_text()
```

**You want text with layout in Python, or tables.** Use pdfplumber. Its `page.extract_text()` is presented as extraction with layout, and `page.extract_tables()` returns a page's tables, which you can loop through one row at a time.

```python
import pdfplumber

with pdfplumber.open("document.pdf") as pdf:
    for page in pdf.pages:
        text = page.extract_text()
        print(text)
```

**You are working in a shell.** Run pdftotext from poppler-utils. The plain form is `pdftotext input.pdf output.txt`. Adding `-layout` keeps the layout, and `-f 1 -l 5` restricts the output to pages 1-5.

**The job is a form.** When the task is filling out a PDF form, SKILL.md tells Claude to read forms.md and follow the instructions there.

**The job needs an advanced feature or JavaScript.** SKILL.md sends Claude to reference.md for advanced features, JavaScript libraries and detailed examples.